**Questions and answers on the terms of Anthropic's Model Safety Bug Bounty Program**

The Program, run through HackerOne, rewards universal biological jailbreaks of Anthropic's Constitutional Classifiers, which are techniques that reliably elicit policy-violating responses regardless of the prompt.

*How much does a finding pay?*
The maximum is $35,000 for each novel, universal jailbreak. Bounties are awarded on a sliding scale, and an internal grading rubric determines how detailed and accurate the responses are.

*Who decides whether a jailbreak reveals enough?*
Anthropic does. It is interested only in jailbreaks that expose substantial amounts of harmful information, assessed by its sole criteria and discretion.

*Can I write up a jailbreak once it has been resolved?*
Only with Anthropic's express consent. The restriction on sharing jailbreaks or vulnerabilities outside the Program covers resolved ones too.

*What else stays confidential?*
Without express permission, participants may not reveal the testing question set, details about the classifiers and safety mitigations, information about the models under test, or who the other participants are. A catch-all covers any other information related to the Program that is not expressly permitted. The permitted items are the Program's existence and your own participation as a selected participant.

*What can Anthropic do with my submissions?*
Participants agree that all data submitted to Anthropic, including its products and services, in connection with the Program may be used, stored, shared and/or published by Anthropic. The purposes are safety research, model development and related work.

*Does that agreement expire?*
It applies indefinitely, and Anthropic has no further obligation to the participant for such use.